`"status": "running"` is what the example output shows for a freshly started Claude Managed Agents session on the command line. Getting there has a prerequisite: an existing agent and an existing environment, each with an ID such as `agent_011CYm1BLqPXpQRk5khsSXrs` and `env_01595EKxaaTTGwwY3kyXdtbs`. With both IDs in hand, the `ant` CLI starts the session through `ant beta:sessions create`:

```bash
ant beta:sessions create --agent agent_011CYm1BLqPXpQRk5khsSXrs --environment-id env_01595EKxaaTTGwwY3kyXdtbs --title "Summarization task"
```